**Append-only code that still loses reasoning**

A code review may confirm that a harness never touches earlier turns, while Claude Fable 5.2 keeps dropping `thinking` blocks with a prefix mismatch. One explanation is an intermediary that changes the history, tool list or system prompt once the request is already built. A recording taken inside the application would miss that change. If traffic reaches the Claude API through a model router, proxy or gateway, take preserved-thinking captures on its outbound side.